**Restricting GitHub by IP address can hide the approval check**

A GitHub organization or enterprise that restricts access by IP address turns away requests from unlisted addresses. One possible result is a pull request with neither a **Claude Approvals** check, which shows whose approval is outstanding, nor a comment from Claude. An owner of that GitHub organization or enterprise fixes it by adding every one of Anthropic's outbound addresses to the allow list. Once they are allowed, a new commit has to be pushed to the pull request.